# Compatibility card: self-hosted workers for Claude Managed Agents

A self-hosted worker is the process that serves a `self_hosted` environment. This card lists what such a deployment is compatible with, starting from the API and ending at the host.

**Release status.** Claude Managed Agents and its prebuilt workers are in beta on two platforms, the Claude API and Claude Platform on AWS. The beta header is `managed-agents-2026-04-01`.

**Data retention.** The feature is not eligible for ZDR (zero data retention), with one exception: self-hosted Managed Agents under Legacy ZDR. A session is a stateful resource, and its transcript remains until you delete it.

**Models.**

| Family | Supported model IDs |
| --- | --- |
| Claude Fable | `claude-fable-5`, `claude-fable-5-1`, `claude-fable-5-2` |
| Claude Mythos | `claude-mythos-5`, `claude-mythos-5-1`, `claude-mythos-5-2`, `claude-mythos-preview` |
| Claude Opus | `claude-opus-4-5-20251101`, `claude-opus-4-6`, `claude-opus-4-7`, `claude-opus-4-8`, `claude-opus-5`, `claude-opus-5-5`, `claude-opus-5-6` |
| Claude Sonnet | `claude-sonnet-4-6`, `claude-sonnet-5`, `claude-sonnet-5-5`, `claude-sonnet-5-6` |
| Claude Haiku | `claude-haiku-4-5-20251001`, `claude-haiku-5-5` |

**Operating system.** Hosts must run Linux or macOS and have Bash at `/bin/bash`. No other location counts, because the worker's `bash` tool executes that path directly and skips the `PATH` lookup.

**SDK worker extras.**

| Worker | Additional host needs |
| --- | --- |
| TypeScript SDK | Node.js 22 or later, with `unzip` and `tar` on the `PATH` |
| Python SDK | No additional binaries |
| Go SDK | No additional binaries |

The Python and Go SDKs need nothing more because archive extraction comes from their standard libraries.